Four included servers and three other options make up one category of connector in the sales plugin from Anthropic's knowledge-work-plugins repository. Otter.ai, Zoom, Fireflies and Gong are the ones that come included, while Chorus, Fathom and Granola are the alternatives the plugin names. The category is conversation intelligence, written as the placeholder `~~conversation intelligence` in the naming that plugins share.